A platform team distributes a plugin whose automatic check stops certain commands from running on shared servers. Priyanka, a developer on another team, has just begun working on those servers through SSH sessions in Claude Desktop and assumes that the check follows her there.

That assumption isn't safe. The check is a plugin hook, and Claude Desktop can drop a plugin's hooks when it copies the plugin to the remote machine, for example when the local computer or the remote machine runs Windows. A dropped hook doesn't run in the SSH session, so it blocks nothing there.

When an organization depends on a hook to block actions, the right step is to ask the organization's administrator to define the hook on the remote machine. Priyanka should raise this with her administrator, and installing the plugin on the server herself is not the fix for a blocking hook.